**Three paths for building with Claude**

Claude Platform offers developers three paths for building with Claude: the Messages API, the Claude Agent SDK, and Claude Managed Agents. Two quantities separate them. One is how much control the developer keeps, and the other is how much of the implementation is handed to Anthropic.

Comparing the paths means asking who is responsible for three things: the agent loop that drives the agent's work, the execution of the agent's tools, and the runtime or infrastructure in which both of these run.

The Messages API sits at the high-control end. A developer who builds on it writes the agent loop, runs their own tools, and runs their own infrastructure. Neither of the other two paths leaves as much in the developer's hands.

The Claude Agent SDK occupies the middle position. It supplies the agent loop and the tool execution, so the developer does not have to write a loop. The process in which that loop runs is still one that the developer operates.

Claude Managed Agents is the path that offloads the most. Anthropic hosts the agent loop, the tool execution, and the runtime on the developer's behalf.

Read in order, the three paths transfer work step by step. Moving from the Messages API to the Claude Agent SDK removes the job of writing the loop while leaving the developer in charge of the process. Moving from the Claude Agent SDK to Claude Managed Agents shifts the hosting to Anthropic as well.